**If I add `updated_at.gte` to a Compliance API local session query, do results get sorted by latest activity?**

They don't. On `GET /v1/compliance/apps/sessions/local`, the Claude Enterprise list of sessions on users' machines, `updated_at.gte` changes which sessions match but leaves ordering and pagination alone, so results remain newest first by `created_at`. The filter selects sessions whose last inference call (a Claude API call made by the client during the session) is at or after the time you give. The `created_at` filters bound sessions by first activity instead. Use `updated_at.gte` to poll for sessions active since your previous pass, alone or combined with `created_at` filters.

```bash
curl --fail-with-body -sS -G \
  "https://api.anthropic.com/v1/compliance/apps/sessions/local" \
  -H "x-api-key: $ANTHROPIC_COMPLIANCE_ACCESS_KEY" \
  -H "anthropic-version: 2026-10-21" \
  --data-urlencode "updated_at.gte=2026-07-09T00:00:00Z"
```